**The $0.50 minimum charge for Claude API invoices**

The $0.50 minimum is the smallest amount Anthropic's billing system can charge, so a Claude API invoice below $0.50 isn't charged on its own. A small amount of usage may therefore produce no invoice at all. The amount isn't dropped: it rolls forward and shows up as an applied balance on the next invoice.